**Host, path, and method restrictions on a Claude Tag credential**

Host, path, and method restrictions on a Claude Tag credential determine which API endpoints Claude can call with it when acting in a tool from Slack. They have no effect on which records an allowed endpoint sends back. Because of that gap, they are a companion to account-level scoping, meaning limiting what the connected account can access in the tool, and an admin should apply both rather than treat the restrictions as a replacement.